Per-turn effort changes how thorough a 5.5 model is partway through a Claude API conversation while preserving the prompt cache. Append a system message with empty content and the new level:

```json
{"role": "system", "content": [], "output_config": {"effort": "high"}}
```

It is a beta: in the Python SDK, pass `"mid-conversation-output-config-2026-07-01"` in `betas`. Changing the top-level `output_config.effort` instead would invalidate cached messages. The per-message form works on all 5.5 models with adaptive thinking, but not with Haiku 5.5's thinking off or Sonnet 5.5's `between_tools`.